**Q: I'm new to Claude Managed Agents. I asked my agent which of 300 contracts have a change-of-control clause, and it started a "workflow run." If everything goes well, what events will I see, and in what order?**

A workflow run executes a program that the agent wrote to run many agents and combine their results. On the session's event stream (Managed Agents is in beta), a typical successful run goes like this:

1. `workflow_run.created` names the run and lists its phases, and `workflow_run.status_running` follows.
2. Phase events mark each phase. Every thread the run creates sends `session.thread_created` with the run's `workflow_run_id`.
3. `workflow_run.status_ended` arrives with `result: {"type": "completed"}`.
4. The agent answers, for example "41 of the 300 contracts have one," and `session.status_idle` arrives with `end_turn`.